A consultant extending Anthropic's Claude for Financial Advisors plugin needs a set of facts about a household that none of the ready-made questions covers. The file `ask-caisey.md`, which sets how Claude questions CAISey, CAIS's assistant, gives a general pattern for any other schema about a household, a schema being the list of fields to fill. Claude writes "For {household}, please give", with the subject's name in place of `{household}`. Each field follows in plain words, in the order Claude was handed them. The question then closes with the identity request: "Please name the household you are answering about, and if more than one household matches, list them instead of answering." The schema itself is never mentioned in the question.